The business-pulse skill from Anthropic's small-business plugin scans an owner's mail and payment tools for risks to include in its one-page snapshot. Mail threads are flagged when they are marked urgent or contain "escalation," "complaint," "cancel," or "refund." Payment transactions in PayPal, Square or Stripe are flagged when they are failed or pending and exceed the threshold kept in the skill's `reference/thresholds.md` file. That threshold is 200, counted in the business's own currency.